**A tool from my wrapped MCP server wasn't held for approval. Bug?**

*MCP tools are `always_ask` by default, I thought.*

That's expected behavior. `always_ask` is the default of the MCP toolset in Claude Managed Agents (beta). Once you wrap a server's tools so that your self-hosted worker serves them, they are declared as `custom` tools, and custom tools default to `always_allow`. Their MCP origin doesn't carry the stricter default along.

Give every wrapped tool declaration its own permission policy. The field's spelling depends on the SDK: Java and PHP use `permissionPolicy`, C# and Go use `PermissionPolicy`, and the other SDKs, Python among them, use `permission_policy`. Copying only the MCP name, description and schema into a declaration sets no policy, so check each tool on the agent.